**Q: When Claude Code changes an artifact I've shared, do my teammates have to reopen it to get the latest?**

They don't. An artifact is a live, shareable web page that Claude Code builds from a session's work, and Anthropic describes it as updating in place. When Claude Code updates the artifact, a page that is already open refreshes where it is, and teammates see the updates the moment they're published. A colleague who has your incident page open during an investigation, for example, sees each newly published update without needing a new link from you.